A public library's catalog assistant crashes out of the chat whenever a patron asks for a book that isn't held. The lookup code raises an exception on zero matches, and it does the same when the catalog server is down.

The assistant's custom tool normally answers Claude API tool calls with `search_result` blocks, which carry citable text with a `source` and `title`. For a failed or empty search, the tool should skip the exception and return a plain text block that describes what happened:

```json
{"type": "text", "text": "No results found."}
```

Claude can then explain the empty result to the patron, and the conversation carries on. The text can be reworded for an outage so the outcome is described accurately. This block goes in the `tool_result` without any search results next to it, since a tool result containing a `search_result` cannot include other block types.